A product manager is scoping two features. One lets customers attend the company's Zoom meetings without leaving its website. The other is a video room for a game, in which every tile, button and layout is designed from scratch by the team. He needs to tell the engineers which Zoom toolkit suits each.

The SDK selection guardrail in the Zoom plugin's Meeting SDK runbook, from Anthropic's knowledge-work-plugins repository, draws the line in two rules. The Zoom Meeting SDK is the one to use when embedding Zoom meeting experiences. The Zoom Video SDK is the one to use when building a fully custom video UX.

Applied to his list, the customer meeting feature goes to the Meeting SDK and the game's video room goes to the Video SDK.